Drawing an architecture diagram for a crossword-hint service, a developer gets stuck on one box. Claude reuses the service's long clue-writing guide from request to request, so he pencils in a database at Anthropic holding the text.

That box misdescribes prompt caching, the feature that lets the API resume from a processed prompt prefix. It is eligible for zero data retention (ZDR), with restrictions that apply to Covered Models. Prompts and Claude's outputs are not stored, unless a model's own data retention requirements apply or storage is needed to comply with law or combat misuse. What is kept is the KV (key-value) cache representation and cryptographic hashes of the cached content, held in memory only for the cache TTL, meaning its lifetime. That minimum lifetime is 5 minutes (standard) or 1 hour (extended); after expiry, entries are deleted promptly, though not immediately.